**The shared session budget in a Managed Agents multiagent session**

A session budget in Claude Managed Agents (beta) is a hard spend cap measured against list cost, meaning consumption priced at public list rates. In a multiagent session, that one budget covers every thread together, and no thread can be given a cap of its own. The platform prices what a thread consumes at the rates of the model serving that particular thread. Advisor consultations draw on the same budget too, and they are charged at the rates of the advisor model.